**Q: Moving backgrounds bother me, so I have reduced motion turned on in my operating system. Theme examples respects that, right? And what about the Motion setting inside the app?**

Right about the system setting. When your system asks for reduced motion, every scene in Anthropic's Theme examples plugin rests in a composed picture, and the bursts of a fireworks show stay hidden on purpose. If no theme is set, a show still lays its own night sky over the Claude Code desktop window for its few seconds. Separately, where the app draws without GPU acceleration, it stops a scene's motion. The app's own Motion setting is less certain: whether it stops the motion depends on the version of the app, and the plugin reads no setting of the app.